# Forum thread: "My scheduled agent sends an email. Message or outcome?"

**Question.** I use Claude Managed Agents (beta, `managed-agents-2026-04-01`) with a scheduled deployment, the feature that starts a session on a cron schedule. Each Monday the agent builds a sales report and emails it. Sending mail is an action in an outside system, so I assume `initial_events` should open with `user.message`. Correct?

**Accepted answer.** Use `user.define_outcome`. The test is whether the run leaves an artifact that the grader can score, and your report is one. A run that produces a report, a dataset or a PR keeps its outcome even when it goes on to email or post the result. Draft a starter rubric to go with the outcome.

Deployments share the default that sessions have:

- One deliverable, such as a weekly report, a scan's findings file or a dataset: start with `user.define_outcome` plus a starter rubric.
- A conversational run, or one with no checkable output: start with `user.message`.

The case you are thinking of is different. When the work itself consists of changing records elsewhere, for example filing, escalating or closing tickets, nothing remains for the grader to score. Those runs begin with `user.message`.

**Follow-up.** Thanks. I also want a `system.message` in that list. Is that allowed? I thought sessions didn't take one.

**Reply.** A session's `initial_events` does not accept `system.message`, but a deployment's does. It cannot be the only entry, though. The list still needs at least one starting event, and only `user.message` or `user.define_outcome` counts as one. For your report, include the `system.message` together with the `user.define_outcome`.